# Configuration review: a PagerDuty connector for Claude Tag

An admin submitted this plan for connecting PagerDuty to Claude Tag, so that Claude can help in channels during incidents. It is the organization's first PagerDuty credential, and the account is not on PagerDuty's EU service region.

```text
Where:             Claude's connectors tab > Add > PagerDuty
Claude's API key:  read-write key from PagerDuty
Allowed websites:  api.pagerduty.com
PagerDuty plugin:  skip
Reach:             save now, adjust channels later
```

**Fields: approved.** The connect form asks for two values. **Claude's API key** takes the key from PagerDuty, and **Allowed websites** is preset to `api.pagerduty.com`, which suits this account.

**Key type: needs a decision.** A read-write key does more than read, because it lets Claude acknowledge and resolve incidents. If the team wants that, the connector should be on only in a private incident channel. If it doesn't, replace the key with a general-access read-only one.

**Reach: change requested.** "Save now, adjust later" conflicts with the point above. The first credential added for a service from the **Claude's connectors** tab turns on in every workspace and channel as soon as it is saved, so this read-write key would be active everywhere until someone narrowed it. Check where a new connector applies before clicking **Connect**.

**Plugin: change requested.** Don't skip it. The PagerDuty plugin from Anthropic's plugin marketplace is how Claude knows how to call the PagerDuty API, and the connector should be paired with it.